**Org reports** in Claude Academy, Anthropic's site of courses on using Claude, shows an organization's report and requires no code. The Admin API's enrollments endpoint is the alternative when the data has to reach your own systems. It fits three jobs: displaying completed courses in a learning management system, matching completed courses with your list of teams or departments, and recognizing members who earn a badge. Only Claude Enterprise organizations without HIPAA readiness enabled can call the endpoint.